Add, remove, or turn off tools is a beta feature of the Claude API for changing tools through a message. It is the way to introduce a tool mid-conversation on a Claude model that runs the prefix check. On such a model, editing the request's `tools` directly can result in a 400 error, even right after a compaction. Sending the change in `messages` depends on platform support.